Tomás connected an MCP (Model Context Protocol) server to his Claude Agent SDK support bot. The server connects and Claude can see its tools, yet the tools never get called. He has been rewriting the prompt to be more insistent, without effect.

The thing to check is permission. In the Claude Agent SDK, MCP tools are granted permission through `allowedTools` in TypeScript or `allowed_tools` in Python's `ClaudeAgentOptions`. A wildcard entry of the form `mcp__servername__*` auto-approves calls to tools from that server.

```typescript
options: {
  mcpServers: {
    // your servers
  },
  allowedTools: ["mcp__servername__*"]
}
```

```python
options = ClaudeAgentOptions(
    mcp_servers={
        # your servers
    },
    allowed_tools=["mcp__servername__*"],
)
```

Tomás replaces `servername` with the key he gave the server in the servers option. A server registered as `claude-code-docs`, for example, uses `mcp__claude-code-docs__*`.